Suppose an administrator wants Claude to query a status API that takes no credential, wants to stop Claude's requests to an upload host, and later needs to review what is allowed or blocked. In Claude Tag, one feature covers all three jobs: the domain entry, a rule added to a Claude Tag Bundle that names hosts and allows or blocks network requests to them. Claude Enterprise organizations can manage these entries through the beta Claude Tag API.